**How to background a task and manage the footer from the keyboard in Claude Code**

The footer in Claude Code shows indicators for tasks, teams, diff and artifacts. Its shortcuts belong to the `Footer` keybinding context. The keys below are defaults, which you can change in `~/.claude/keybindings.json`.

1. **Move a running task out of the way.** While a task runs in the foreground, press Ctrl+B, or the chord Ctrl+X Ctrl+B. Either one runs `task:background` from the `Task` context and backgrounds the current task.
2. **Move among footer items.** Right (`footer:next`) and Left (`footer:previous`) step from one item to another. Down or Ctrl+N runs `footer:down`. Up or Ctrl+P runs `footer:up`, which deselects when you are already at the top.
3. **Open an item.** Enter runs `footer:openSelected`. For a selected item such as a row in the agent panel under the prompt, this holds even if your `Chat` block maps `Enter` to `chat:newline` or `chat:queueSubmit`.
4. **Stop an agent or workflow.** Select it and press `x`, the default for `footer:close`. The key stops the selected agent or workflow. If it is no longer running, `x` dismisses its row.
5. **Let go of the selection.** Escape runs `footer:clearSelection`.

Selecting a footer item doesn't switch off the rest of your chat shortcuts. A `Chat` binding on a key that `Footer` doesn't use stays active, and `Shift+Tab` for `chat:cycleMode` is one example.